A newsroom's Model Context Protocol (MCP) server keeps a table of which client is following which draft article, so it can announce edits. Hugo, who maintains it, wants to know how following a document works in stateless MCP.

SEP-2575, the Final MCP proposal created 2025-06-18, removes `resources/subscribe` and `resources/unsubscribe`. Such subscriptions are inherently stateful, since the server must remember which resources each client subscribed to. Clients instead declare the resources they want updates for in the `notifications` param of a `subscriptions/listen` request, which opens a long-lived notification channel:

```json
"notifications": {
  "resourceSubscriptions": ["<draft URI>", "<another draft URI>"]
}
```

The server then sends `notifications/resources/updated` on the listen stream for matching resources. Hugo reads the URIs from each listen request rather than from separate subscribe calls. The proposal is preserved as a historical record, and the current MCP specification carries the authoritative requirements.